Broad source disclosure marks strong copyleft: GPL-2.0, GPL-3.0, AGPL-3.0, OSL and, depending on version, EUPL, with AGPL reaching network use as well. Where disclosure is limited to the file or library level and linking rules vary, the license counts as weak copyleft, a group that includes LGPL-2.1, LGPL-3.0, MPL-2.0, EPL-1.0, EPL-2.0 and CDDL. Claude sorts dependencies along this line when running `oss-review`, the open source compliance skill of the ip-legal plugin in Anthropic's claude-for-legal repository.